**Finding the exact scope for a Zoom Meetings operation**

Before implementing a call to a Zoom Meetings endpoint, look up its exact scopes on the Zoom API Hub page for that operation. The reason is that Zoom defines scope names separately for each operation, and those names are frequently granular. This advice appears among the notes of the Zoom Meetings API reference file, `meetings.md`, in the partner-built Zoom plugin in Anthropic's anthropics/knowledge-work-plugins repository.